An ignored instruction in a Claude prompt is dead weight: it is nearly free while cached, and deleting it will not cut the app's cost. It can be identified from existing transcripts. Count the artifacts that the instruction demands, such as plan-file writes, then subtract the occurrences of the marker that come from the prompt itself. A corrected count near zero means that the model is ignoring the text.